Priya runs a small recruiting agency and has just started paying for LinkedIn Sales Navigator. She would like to ask Claude questions about the tool while she works, and she wants to know whether any help she adds comes from LinkedIn itself or from an outside author.

The Claude marketplace lists a plugin for this purpose, Sales Navigator Guide by Khalid Saidi, at claude.com/marketplace/plugins/guide-for-sales-navigator. The listing describes it as an "Independent guide to LinkedIn Sales Navigator" and states plainly: "Not affiliated with LinkedIn." Its content comes from paraphrased notes on Sales Navigator's help articles, so Priya should read it as one person's guide and not as official LinkedIn material.

To use it, she opens the listing page and selects Add to Claude, which opens in a new tab.